To keep an international hiring project moving from one session to the next, Anthropic's claude-for-legal employment-legal plugin saves the outstanding work to disk. Every open item found in Steps 2-4 of the planning workflow goes into one newly written YAML file for the country, stored at `~/.claude/plugins/config/claude-for-legal/employment-legal/expansion-[country-slug].yaml`. This persistent file is called the expansion tracker, and Claude is instructed to create it in Step 5 of the international-expansion skill.